**Async tools in the Anthropic TypeScript SDK**

Async tools were added to the Anthropic TypeScript SDK in version 1.19.0, released on 2026-12-09. The feature consisted of three pieces: a `status` field on tool results, a tool named `wait_20261101`, and the capability `capabilities.async_tools`. Claude Managed Agents changed in two ways in that release. Sessions and deployments gained `async_tools`, and custom tools gained `permission_policy`.